**`pkill` refusal in Claude Code's Bash tool**

A `pkill` or `pkill -f` command in a Bash tool call is refused by Claude Code when its pattern matches the Claude Code process itself. This check exists on Linux only. Claude Code first tests the pattern with `pgrep`, and it refuses if its own process ID appears among the results. Before v2.1.214, such a command ran on Linux, and the matching pattern killed the Claude Code session in the middle of a turn.